At a logistics company, a dispatch assistant sends its Claude API calls through a shared model router run by another team. The assistant's outgoing requests only ever append new turns, yet Claude Fable 5.2 keeps dropping earlier reasoning.

Claude Fable 5.2 uses preserved thinking, where each `thinking` block's `signature` records the system prompt, tools and prior messages, and the API requires a match when the transcript returns. What counts is the request that the API receives. A router can rewrite the system prompt, the tools or the history after the application code has built the request, so logs from inside the assistant may show a clean history that never arrived.

Whenever a gateway, proxy or model router sits on the path to the API, capture requests as they leave that layer. The dispatch developer arranges logging on the router's outbound side and compares consecutive bodies from there.